A developer building a records-archive service dumps exported Claude chats and activity events into object storage as bare JSON files. Months later, a colleague asks where one file came from and whether it has changed, and nothing stored can answer.

What is missing is chain of custody: a trail showing a record's origin and integrity. Records exported from the Claude Compliance API should be stored with provenance metadata made of four items: the source endpoint, the query parameters, the run timestamp, and a content hash of each record. The exporter computes the hash itself, as the list endpoints supply no checksum.

An illustrative entry, in a layout of the developer's choosing:

```text
endpoint:   /v1/compliance/activities
parameters: limit=5000, before_id=activity_01DeFgHjKmNpQrStUvWxYzAb
run time:   <timestamp of the export run>
hash:       <content hash of this record>
```

Rehashing the stored record later shows whether it still matches.